**`agentpolicy resume` and what follows a stop**

`agentpolicy resume` undoes a stop in the openshell-policy reference (anthropics/claude-quickstarts), but only the stop whose scope matches. A session halted by `stop --all` stays halted after `resume --session`. When a session whose OpenShell sandbox was locked down runs again, it gets a replacement sandbox and not the old one. The replacement begins with the current starting policy of the profile (the kind of agent), so the rules the session had been granted and the contents of `/workspace` are lost. For as long as a stop is in force, promote, which adds used grants to `policy.yaml`, ignores the covered sessions' grants.